`/healthz` and `/readyz`, the Claude apps gateway's liveness and readiness endpoints, are both exempt from `access_control.allow_cidrs`, the gateway's allow list of client address ranges. As a result, health probes keep working on a locked-down listener. An operator can restrict `access_control.allow_cidrs` to the ranges that developers connect from, and `GET /healthz` and `GET /readyz` still answer probes that come from an address outside the list.